**Child first, then parent**

A support agent lists a billing agent, and the billing agent's model has a retirement date. Start with the billing agent: give it a supported model, which produces a new version. Then update the support agent so its list points at that version. The order follows from the dependency, because the new version must exist before a list can reference it. This is the procedure for any listed agent in Claude Managed Agents (beta), and skipping it makes session creation with the support agent return a 400 error after retirement.